# Planning memo: mapping an admin screen to Claude Files API methods in Ruby

The team wants an internal page for the files that its application keeps in the Claude Files API. The backend uses the Anthropic Ruby SDK, version 1.64.0 or later, where file operations are methods of `client.files`. This memo matches each control on the screen to the call behind it.

| Control | SDK call |
|---|---|
| Table of stored files | `client.files.list`, stepped through with `auto_paging_each` |
| "Details" link | `client.files.retrieve_metadata` |
| "Remove" button | `client.files.delete` |
| "Summarize" button | `client.messages.create` with a file reference |

**The table.** `list` is the method that enumerates stored files, and `auto_paging_each` is its companion for iterating over the results. The backend combines the two to fill the rows.

**Details and Remove.** Both are covered by the SDK already. `retrieve_metadata` and `delete` sit on `client.files` next to `upload`, `download` and `list`.

**Summarize.** This is the one control that leaves `client.files`. Asking Claude about a file is a Messages API request whose user message has two content blocks, one identifying the file and one stating the instruction. For a row holding a PDF:

```ruby
message = client.messages.create(
  model: :"claude-opus-5-6",
  max_tokens: 16000,
  messages: [{
    role: "user",
    content: [
      { type: "document", source: { type: "file", file_id: file_id } },
      { type: "text", text: "Summarize this document." }
    ]
  }]
)
```

The variable `file_id` is the `id` that the application received when it uploaded the file. Rows that hold images need `type: "image"` on the first block instead of `type: "document"`, so the button has to know which kind of file its row represents.